**Q: My shell startup file exports an API key for other scripts. Can I have one `ant` command use my browser login without editing that file?**

Yes. In Anthropic's `ant` CLI for the Claude API, an exported `ANTHROPIC_API_KEY` or `ANTHROPIC_AUTH_TOKEN` outranks the profile that `ant auth login` stored, so the variable has to be unset for the profile to be used. You can remove both for a single command with `env -u`:

```sh
env -u ANTHROPIC_API_KEY -u ANTHROPIC_AUTH_TOKEN ant models list
```

The variables stay exported in your shell for the scripts that read them, and only this invocation runs without them. On `ant` 2.17.0 or later, passing `--profile <name>` also makes a request ignore both variables.